With the conference over, event planner Ibrahim wants the daily agenda panel gone for good from both his Android phone and his tablet.

The panel is a Claude-made home screen widget in Claude for Android, in beta on the Pro, Max, and Ultra plans, and one deletion covers both devices. Ibrahim opens the widget's page by tapping it in Artifacts, taps the menu at the top, then taps "Delete widget."

That action can't be undone, and it reaches beyond the home screen. It deletes the widget's artifact and its copies on his other devices. It usually also deletes the scheduled task that fed the widget, along with the past runs and their chats. Ibrahim should save anything he needs from those chats first. If the task is still listed afterwards, he deletes it under Scheduled.